**I figured denylists get looser treatment than allowlists. Is `blocked_domains` on a Claude Managed Agents web tool less strict about size or repeats?**

No. `allowed_domains` (the only hosts a tool can reach) and `blocked_domains` (hosts it can never reach) follow identical rules on the `web_search` and `web_fetch` config entries:

- A list holds at least 1 and at most 64 domains.
- Every domain is 1 to 255 characters long.
- A domain may appear only once per list.
- One config entry takes one list or the other, never both.

Breaking these rules gets a 400 `invalid_request_error`. For an entry with both lists, the message includes `Only one of allowed_domains or blocked_domains may be set.` That restriction is per entry, so an allowlist on `web_search` alongside a blocklist on `web_fetch` is fine.